**My mental model is that a server handles 128 things at a time, full stop, so a big workflow run would starve everything else. Correct?**

That model undercounts. On a self-hosted Claude Managed Agents server, the agents started by dynamic workflows (beta; an agent writes a script that starts many agents and combines their results) run on top of the server's other turns. With `scheduler.max_concurrent_turns` at its default, one server can run up to 128 workflow agents at once alongside its 128 other turns.

Plan hardware for that added load. If your runs often approach 128 workflow agents, give each server 4 vCPUs and 8 GiB of memory, plus 1 GiB when the Files API is in use.